When `t.thinking()` comes back empty in Java code that calls Sonnet 5+, Opus 4.7+, Mythos 5/5.1/5.2 or Fable 5/5.1/5.2, the request has most likely kept the default display setting. On these Claude models thinking display starts as omitted, so the thinking text has no content unless the request opts in. The opt-in on the Claude API Java SDK is one extra call on `ThinkingConfigAdaptive.builder()`, namely `.display(ThinkingConfigAdaptive.Display.SUMMARIZED)`:

```java
ThinkingConfigAdaptive thinking = ThinkingConfigAdaptive.builder()
    .display(ThinkingConfigAdaptive.Display.SUMMARIZED)
    .build();
```